**Trying the install before announcing it**

Rafael has just edited his Claude Code marketplace so that one plugin's zip download gets a token from a script. Before telling forty colleagues to install it, he wants to confirm that the entry works and see what they will be asked.

The check is an ordinary install from the shell. For an entry that sets `headersHelper` (the command that prints the download's headers as JSON, available in Claude Code v2.1.238 or later), he runs:

```bash
claude plugin install my-plugin@your-marketplace
```

The part before `@` is the entry's `name`, and the part after it is the top-level `name` in `marketplace.json`. Claude Code displays the helper command and the archive URL, which lets Rafael verify that both are the ones he intended. The zip is downloaded only once he accepts.